**Handling the `text` block that precedes a `tool_use` block**

The `text` block that can come before a `tool_use` block in a Claude Messages API response holds Claude's explanation of its actions. It has no fixed format. Claude models, Claude Opus 5.6 included, might use various phrasings and approaches from one response to another. Application code should treat the block like any other assistant-generated text and avoid relying on specific formatting conventions. The details of the call itself are in the `tool_use` block, which carries the `id`, `name` and `input` fields.